**Cyber Verification Program tier in the Claude Code startup header**

The Cyber Verification Program access tier became part of Claude Code's startup header in version 2.1.332. It is printed beside the model name. Two conditions both have to hold for it to appear there: the user's tier must apply to that model, and the user must be signed in with a claude.ai account.